`cmsp_` and `rbac_group_` are the prefixes of two kinds of tagged ID in Claude Compliance API activity records about Claude Code managed settings. An ID that starts with `cmsp_` identifies a settings profile and appears in `profile_id` and `catch_all_profile_id`. An ID that starts with `rbac_group_` identifies a user group and appears in `group_id`. The activity `org_claude_code_managed_settings_assignment_deactivated` carries one of each.